**Q: Sent Claude Tag a DM, got silence. What's wrong?**

Ask your admin, because two conditions govern direct messages (DMs) with Claude Tag. First, a DM uses a Claude account of your own in the organization, so you need one. Second, an Owner can turn DMs off for everyone.

Leaving out the @-mention is not the cause, since it is optional in a DM. Both conditions apply to anything you plan to run there, including routines such as morning meeting prep notes or a Friday recap, so sort out access with your admin when Claude does not answer.